**How the Litigation Counsel Plugin stores a portfolio**

The Litigation Counsel Plugin, kept as `litigation-legal` in the anthropics/claude-for-legal GitHub repository, supports in-house counsel who own many matters at once. Its portfolio data sits in a folder called `matters/`, which has two layers.

The first layer is the ledger, a single file named `_log.yaml`. It gives each matter one row and covers every matter, closed ones included. The plugin's skills can parse it, and it is the source of truth for rollups, the status summaries drawn across the portfolio.

The second layer is per-matter detail. Each matter has its own folder, and this is where humans read and edit. Two files live inside it: `matter.md` carries the narrative intake, the theory and the posture, and `history.md` is an append-only event log. The paths follow this pattern:

```
matters/_log.yaml
matters/[matter-slug]/matter.md
matters/[matter-slug]/history.md
```

The placeholder `[matter-slug]` stands for the matter's slug, its short identifier. A slug is written in lowercase, joins its words with hyphens and ends with the year. The folder's own guide, `matters/_README.md`, gives `acme-v-us-2026`, `ftc-inquiry-2026` and `employment-smith-2026` as samples. A folder's name matches its slug exactly, so a matter with the slug `ftc-inquiry-2026` keeps its narrative at `matters/ftc-inquiry-2026/matter.md`. The trailing year has a purpose: it keeps the slug stable even if a similar matter arises later.